**Seeing `"claudeai-proxy"` in MCP status output**

A server proxied through claude.ai shows up in the Python Agent SDK's `get_mcp_status()` results with a config whose `type` is `"claudeai-proxy"`, along with a `url` string and an `id` string. This shape, `McpClaudeAIProxyServerConfig`, is output-only, so it is not one of the `McpServerConfig` input variants. Together with the stdio, SSE, HTTP and SDK forms it makes up the reported-config union `McpServerStatusConfig`.

```python
# response is the result of ClaudeSDKClient.get_mcp_status()
for server in response["mcpServers"]:
    config = server.get("config", {})
    if config.get("type") == "claudeai-proxy":
        print(server["name"], config["url"], config["id"])
```